# Worked example: clearing a gambling ad in the Claude moderation pipeline

Moderation checks content against a written policy before release and ends in publishing, rejection or human review. The Claude Cookbook guide "Content policy enforcement with Claude" demonstrates this with ad clearance for Northwind, a fictional media network. The rule below is synthetic, like all the guide's policies and brands, and is not compliance guidance.

```json
{
  "id": "5.1_nj_gambling_helpline",
  "policy_ref": "5.1",
  "policy_text": "Gambling creatives running in New Jersey must display the 1-800-GAMBLER helpline.",
  "action": "block",
  "scope": {
    "all": [
      {"field": "state", "op": "eq", "value": "NJ"},
      {"field": "ad_category", "op": "eq", "value": "gambling"}
    ]
  },
  "when": {
    "not": {"field": "disclaimer_text", "op": "regex", "value": "1-800-GAMBLER"}
  }
}
```

`scope` says where the rule applies, and `when` describes the violation.

The inputs have two origins. Claude extracts `ad_category` and `disclaimer_text` from the creative. `state` belongs to the context schema, which holds placement facts the platform already knows, so application code passes it in with the verdict request and no extraction happens for it.

The engine calls no model and evaluates these cases identically every time:

- **New Jersey gambling ad, helpline in the disclaimer:** the rule does not fire.
- **New Jersey gambling ad, disclaimer text without the helpline:** the rule fires, and `block` means rejection.
- **Gambling ad in another state:** the ad is outside the scope.
- **A needed value is missing:** it evaluates to unknown. Fields are nullable on purpose, as with `apr_disclosed` typed `boolean | null`, because "couldn't tell" differs from false. A rule that would fire but can't be confirmed yields `needs_review`.

Each verdict carries a per-assertion audit trail. The same code also moderates marketplace listings and community content.